Vendors package their products differently, some charge by usage and others by seat, and enterprise deals can carry custom prices, all of which make a fair price comparison difficult and call for stated caveats. Findings about competitors also go stale, which is why a brief should carry a date and mark fast-changing areas. These cautions come from the tips in the competitive-brief skill of Anthropic's product-management plugin.